**`BetaExternalKey`**

`BetaExternalKey` is the object type returned by the Claude API's beta Get External Key endpoint, `GET /v1/organizations/external_keys/{external_key_id}`. It represents a CMEK external key config that belongs to the caller's organization. In the sample response, the object identifies itself with `"type": "external_key"` and holds a `provider_config` that points to an AWS KMS key.